**Securing MCP over a transport other than HTTP or STDIO**

A team that carries Model Context Protocol (MCP) traffic over something other than HTTP or STDIO, and that supports authorization there, has a mandatory obligation: it has to apply the established security best practices of whichever protocol it uses. The MCP authorization flow itself is defined for HTTP-based transports. Version 2026-07-28 of the specification places this MUST requirement on what it calls alternative transports.